An administrator who needs to govern how the Claude Desktop app and its Code tab (Claude Code) behave across a company has three mechanisms to choose from. Controls can be changed in the admin console, keys can be written into managed settings files, or device management policies can be applied. These enterprise configuration options belong to organizations on a Team or Enterprise plan.